# Troubleshooting: the progress bar says "running" but never moves

**Applies to:** clients of Claude Managed Agents (beta, header `managed-agents-2026-04-01`) that display workflow runs. A run executes an agent-written workflow in the background and moves through named phases.

**What you see.** The display marks a run as active, yet no phase has started or finished for a long time.

**Check 1: has the run started at all?** State comes from four event types: `workflow_run.created`, `workflow_run.status_running`, `workflow_run.status_idle` and `workflow_run.status_ended`. If `workflow_run.created` is the only one recorded for the run, it has no status event and hasn't started running. Label it as not started rather than active.

**Check 2: does the client read phase events?** Status events don't measure progress. The bar has to be driven by `workflow_run.phase_started` and `workflow_run.phase_ended`. A client that collects only the four state types has nothing to advance the bar with.

**Check 3: did anyone send `user.interrupt`?** After an interrupt, a session's runs might pause or might keep going, and the events might not distinguish the two. A paused run can go on showing as running.

**Fix for check 3.** Send a `user.message` asking the agent to continue its runs, since they might be waiting for exactly that. If the session is `idle` with `budget_reached`, raise or remove the budget before sending. Act promptly, because pausing doesn't freeze the run's lifetime and the run can end with `timeout_error` while paused.

**Display advice.** Once an interrupt has been sent, show each open run's state as uncertain. Keep listening for `workflow_run.status_ended`, which is emitted for any run that ends after the interrupt, and read its `result` to learn how the run finished.